An operations lead at a logistics company realizes that nobody on her staff could read through everything employees ask AI tools to do, and she wonders how larger organizations plan to spot abuse. KPMG's Todd Lohr discussed this problem in a November 2026 interview with Anthropic, pointing to the automated misuse review in Anthropic's Enterprise Frontier Safeguards. According to Lohr, the review helps provide an additional layer of oversight by continuously evaluating how AI systems are being used and flagging signs of serious misuse for KPMG's team to review. His reason was scale. As AI capabilities become more powerful and autonomous, he said, organizations need to identify potential misuse, emerging risks, and unintended outcomes "at a scale that manual processes simply can't support."